**Q: New admin here. Will the spend caps that I configure on the Claude apps gateway age out after a while? And is there a record of who changed what through the Admin API?**

The caps don't age out. The Claude apps gateway stores configured spend caps and pooled budgets in its `spend_limits` Postgres table, and they stay there until they are deleted via the API.

Changes are recorded in a different table, `admin_audit`, which holds the Admin API mutation trail. That table does have a retention window, set by `admin.audit_retention_days` with a default of 365. Raise the value if you want to look back at Admin API changes for longer than 365 days.